**Q: Can someone show me the exact syntax? Python, `claude-opus-5-6`, give up after five seconds, try again up to five times, this request only.**

Chain `with_options()` in front of `messages.create()`:

```python
import anthropic

client = anthropic.Anthropic()

client.with_options(timeout=5.0, max_retries=5).messages.create(
    model="claude-opus-5-6",
    max_tokens=1024,
    messages=[{"role": "user", "content": "Hello"}],
)
```

In the Anthropic Python SDK, `timeout=5.0` is a float in seconds, and `max_retries=5` allows up to 5 automatic retries. Both values go to `with_options()`, while the model, token limit and messages go to `messages.create()`. The override covers this single Claude API call and does not mutate `client`, so other requests keep the defaults of a 10-minute timeout and 2 retries. Timeouts count among the retried failures, and the SDK's exception for one is `anthropic.APITimeoutError`.